Two files confuse a developer at a farm-equipment dealer who is making a parts catalog and a repair-manual server reachable from Claude Enterprise. Both files seem to want a list of servers, and she has filled in only one.

A Docker Compose install of an MCP tunnel lists each route (a named path to an internal MCP server) twice. The proxy config, `config/mcp-proxy.yaml`, holds the name and URL under `routes`:

```yaml
routes:
  parts: http://parts-mcp.example.corp:8080
  manuals: http://10.0.12.7:9000
```

The tunnel client config, `config/tunnel-client.yaml`, repeats only the names under `servers`:

```yaml
servers:
  - name: parts
  - name: manuals
```

If the dealer later deploys another install of this same tunnel, that install must use the same routes. Both servers must require OAuth, as every routed MCP server does.